**Renewal tracking with Ivo in Claude: is there anything built in?**

Yes. The Ivo plugin for Claude includes a skill named `renewal-calendar`, and its job is to build renewal calendars. It sits alongside the plugin's other abilities, which cover asking contract questions, comparing terms and retrieving extracted data with supporting quotes. The plugin's prerequisites apply to the skill as well: you need a paid Ivo account with Intelligence access and permission to the relevant contract rooms, and you connect Claude using your workspace's MCP URL and OAuth.